The text editor tool, which lets Claude view and modify text files, is a client-side tool, meaning that it runs in the developer's own environment. When used with the `/v1/messages` endpoint, it is eligible for zero data retention, with restrictions that apply to Covered Models. It is also eligible for HIPAA readiness on that same endpoint.